**Planning which AWS addresses Claude will reach**

Suppose Claude will work with S3 in `us-west-2`. The addresses involved are `s3.us-west-2.amazonaws.com` and `*.s3.us-west-2.amazonaws.com`, which together cover S3 in that one region. Work out a list like this for every AWS service Claude will call, and have it ready ahead of time. Knowing these AWS service hosts is one of the prerequisites for connecting an AWS role in Claude Tag.